**Protocol or MOP? Where Safety Assessment Detail Goes**

Section 8.2 (Safety and Other Assessments) of the FDA clinical protocol template, an asset of the clinical-trial-protocol skill in the anthropics/healthcare repository, divides content between the protocol and its companion documents. The protocol gives a high-level discussion of all procedures, while detailed information can be placed in a MOP or SOP, the template's names for documents that hold procedural detail. Timing at each study visit lives in a third place, Section 1.3, Schedule of Activities (SoA), and does not need repeating in 8.2.

| Assessment | Written in the protocol | Placed in the MOP or SOP |
|---|---|---|
| Electrocardiograms (EKGs) analyzed at a central laboratory | A summary of collection (e.g., equipment), transmission and archiving instructions | A further outline in the MOP |
| Radiographic or other imaging | The specific imaging required and, as appropriate, what is needed to perform specialized imaging | Standardized performance and equipment specifications may go in the MOP or a separate SOP |
| Special assays or procedures | Specific research assays, estimated volume and type of specimen per test, and a brief explanation of preparation, handling, storage and shipment | Detailed specimen discussion in the MOP |

Some items are asked for in Section 8.2 itself. For EKGs, it says whether the test is for screening only and gives collection and interpretation instructions, such as time points relative to dosing. Locally read EKGs call for a statement of handling, format (digital or paper) and local review instructions. For special assays, whose examples are immunology assays, pharmacokinetic studies, flow cytometry assays, microarray and DNA sequencing, the protocol names which laboratory performs which assay when more than one is used. It also flags variability-reducing approaches such as centralized laboratory assessments and notes, where appropriate, that qualified personnel do the work.